**Loading `.envrc`, devbox or nix environments into Claude Code's Bash commands**

Getting a directory's `.envrc` variables into Claude's Bash commands starts with permission: every directory containing an `.envrc` needs `direnv allow` run in it once. The variables then have to reach `CLAUDE_ENV_FILE`, the preamble script that Claude Code runs before Bash commands, through this command:

```bash
direnv export bash > "$CLAUDE_ENV_FILE"
```

On a devbox or nix setup, `devbox shellenv` or `devbox global shellenv` stands in for the `direnv export bash` part. In `~/.claude/settings.json`, the command is registered twice: under `CwdChanged` without a matcher, and under `SessionStart` with the matcher `startup|resume|clear|fork`.